**Character set of the manifest `name`**

`name` in `.claude-plugin/plugin.json`, the manifest of a plugin uploaded through the Claude Enterprise Plugins API, may be built from three kinds of characters: lowercase letters, digits, and hyphens. The letters can come from any alphabet, so the rule is not limited to `a` through `z`. The maximum length is 64 characters. The API rejects a `name` containing uppercase letters, spaces, underscores, or any other punctuation.